**Sizing the post-`end_turn` limit**

The post-`end_turn` limit is a deadline that an application chooses for itself when Claude has ended its turn and async tool calls (custom tool calls answered as `running`) are still open on the Claude API. It caps how long the application waits for results. Make it longer than the slowest tool takes. When the limit passes, the application ends the calls.